**Putting apps and devices online securely from Claude**

Someone who wants to get an app, an API, an agent or a device online securely while working in Claude can look in the Claude marketplace on claude.com for a plugin described for that job. According to its own listing, it adds login, blocks bad traffic and debugs every request. The plugin is called ngrok, and it can be added to Claude from that marketplace page.